**Beginner worry: I read that Claude Sonnet 4 alters the history on a new turn. Could my messages get merged, reordered, or lose their cache markers?**

Only thinking blocks, which hold Claude's reasoning, are touched. Claude Sonnet 4 (on platforms that still serve it) keeps just the current turn's thinking by default and strips the rest when you send a user message that isn't a tool result.

The request the Claude API processes has the same user and assistant messages in the same order. Every `tool_use`, `tool_result`, and text block is still present, and cache breakpoints stay where you placed them. Expect one consequence: the prompt cache for messages misses from the first stripped block. Claude Haiku 4.5, Claude Sonnet 4.5, Claude Opus 4.1, and Claude Opus 4 strip the same way.